Code that reads attributes such as `status_code` or `headers` from HTTP objects returned by the Anthropic Python SDK keeps working after the upgrade from `0.x` to v1, because the attributes are identical. What changes is the type: annotations and `isinstance` checks naming `httpx.Response`, `httpx.Request` or `httpx.Headers` must name the `httpx2` classes instead. The objects concerned are `APIStatusError.response`, `APIConnectionError.request`, the `http_response`, `.headers` and `.url` of raw responses, and the `response=` argument passed to custom `http_client` event hooks. With `err` as an `anthropic.APIStatusError`:

```python
# Before
response: httpx.Response = err.response

# After
response: httpx2.Response = err.response
```